**Q: After an acquisition we have two identity providers, and some people in both share one email domain. Can Claude handle that under one company?**

Yes, with centralized management, which is in beta on Claude Enterprise plans. It supports multiple identity providers: you can connect more than one SSO and SCIM configuration under a single parent organization, the level that represents your company. Each verified domain is routed to one or more of them. You set this up on the Identity providers page at admin.claude.com.

For the shared domain, use split domains. A split domain is one domain routed to more than one identity provider for sign-in, and you can choose who sees each identity provider at sign-in. Split domains are managed on the Domains and Identity providers pages.